# How to Authenticate the Claude Code Base Action with Workload Identity Federation

The Claude Code Base Action (`anthropics/claude-code-base-action`) runs Claude Code inside a GitHub Actions workflow. It can authenticate without a static API key or OAuth token by using Workload Identity Federation. In that flow the action fetches the workflow's GitHub OIDC token, and the Claude Code CLI exchanges that token for a short-lived access token.

**Step 1: grant the permission.** The job needs `id-token: write`. The README's example also grants `contents: read`.

**Step 2: pass the federation inputs.** The example supplies three of them next to `prompt`, all with placeholder values:

```yaml
permissions:
  contents: read
  id-token: write

steps:
  - name: Run Claude Code with workload identity federation
    uses: anthropics/claude-code-base-action@beta
    with:
      prompt: "Your prompt here"
      anthropic_federation_rule_id: fdrl_xxxxxxxxxxxx
      anthropic_organization_id: 00000000-0000-0000-0000-000000000000
      anthropic_service_account_id: svac_xxxxxxxxxxxx
```

The rule ID begins with `fdrl_` and is the input documented as requiring `id-token: write`. The organization ID is the UUID of the Anthropic organization. The service account ID, which begins with `svac_`, names the account that the federated token acts as.

**Step 3: consider the two remaining inputs.** `anthropic_workspace_id` takes a workspace ID of the form `wrkspc_...`, and `anthropic_oidc_audience` sets the audience for the GitHub OIDC token request. All five federation inputs default to an empty string.

**Step 4: remove static credentials.** Do not set `anthropic_api_key` or `claude_code_oauth_token` alongside the federation inputs. A static credential takes precedence, so leaving one in the step means federation will not be used.